A marketing manager keeps a product launch in its own project. One morning a conversation she started outside that project mentions a detail from the launch, and she suspects a mix-up. In Claude Desktop on third-party (3P), project memory can explain it. Each project has Markdown memory notes at `local-agent-mode-sessions/.../spaces/<projectId>/memory/` in the application-data directory, where `<projectId>` stands for that project's ID. Sessions in the Claude tab inside the project read these notes and update them. In Claude Desktop 20.10192.0 or later, sessions outside the project can also read them by default. She can check whether her app is at that version or newer, then look at the Markdown files in the launch project's `memory/` folder for the detail she saw.